**Did anyone ask about budgeting?**

Halfway through the last hiring discussion at a housing charity, the programme manager realized that nobody had tested the candidate on managing money, though the job required it. She wants to spot that kind of hole before the meeting next time.

Claude Cowork can check for it. She places the competency rubric and the interview plan with the scorecards in the working folder, the folder Cowork reads from and writes to. Her prompt for the debrief brief then includes the words "which competencies weren't covered". That request has Cowork check the scorecards against the rubric, so the panel knows where it is deciding without evidence. Because her criteria sit beside the data, both convergence and gaps are measured against the bar she set for this role.